A run that pursues one goal over several days needs a model that stays productive the whole way and still follows the instructions it received at the start. Claude Fable 5 sustains output across such multiday runs and retains instructions well on tasks that are both long and complex. This capability is called long-horizon autonomy, and Claude Fable 5 is improved in it compared with Claude Opus 4.8.